An auto-repair diagnostics app on Claude Mythos 5.2 logs a 400 error saying a block `is bound to a different conversation`. The developer spends an afternoon hunting for a bug that mixes up two mechanics' chats and finds none.

The wording comes from the prefix check, which the API reference calls the conversation check. Models with preserved thinking, Claude Mythos 5.2 among them, record a fingerprint of each thinking block's prefix in that block's `signature`. The prefix is everything that came before the block: `system`, `tools`, and every earlier message. If that content differs when the block is sent back, the check fails, even within one mechanic's single chat.

So the place to look is code that changes history, such as a system prompt rebuilt with the current vehicle's details. Moving those details into a new message at the end keeps the prefix matching the signature.